**The do-not-retry error message in an MCP tool**

A do-not-retry error message is what an MCP tool that changes data should send when it can't tell whether the change went through, for example because the API didn't reply. The message does three jobs: it states that the outcome is unknown, tells Claude not to try again, and asks Claude to have the person check. A `book_room` tool written with the MCP Python SDK raises it like this:

```python
raise ToolError(
    "The booking may or may not have gone through. "
    "Do not retry or book another room. Ask the person to check."
)
```